On Claude Opus 5, a per-message `output_config` moves a conversation to another effort level (the amount of tokens Claude spends) without losing the prompt cache, on supported platforms. It cannot be combined with `thinking: {"type": "disabled"}`, which returns a 400 error with a per-message effort change and also at `xhigh` or `max` effort. Either omit `thinking` (`Thinking` in the C# and Go SDKs) or send adaptive thinking:

```json
{"thinking": {"type": "adaptive"}}
```